`expires_at`, shown in a Google Cloud project's data controls (retrieved through the beta data controls API on the Claude API), gives the time until which an old key or bucket has to be kept. It matters after an Enterprise Frontier Safeguards (EFS, beta) key or bucket setting for Google Cloud's Agent Platform is replaced, removed, or turned off. Anthropic still needs the old resource for data that is already stored. Until the listed time, it must keep working in Google Cloud with the access that the customer granted.